**`scope` at the token endpoint on billing connections**

`scope` has a fixed value in the token responses of a `billing:attribution` connection, the Claude Platform OAuth (beta) link that bills a customer for Claude API requests. Whether the response answers a code exchange or a refresh, the field is always `workspace:inference` and doesn't echo the scope that the app asked for. As a request parameter, `scope` is barred from refreshes on these connections: the app must leave it out, and sending it produces the error `invalid_scope`.